A Claude Code self-hosted environment, which runs sessions on an organization's own infrastructure, is the common destination for sessions from every supported surface. All of them route to the same environment. As a result, the organization sets it up once, and it works wherever the team starts a session.